Sentiment, action items and summaries produced from a meeting in real time are the aim of one bot design in the partner-built Zoom plugin's Meeting SDK Linux guide. Live audio flows first to AssemblyAI for transcription, which also provides speaker diarization. The transcript then goes to Anthropic for AI analysis, including sentiment analysis, and from there the design identifies actions and generates a summary. The guide numbers this design Scenario 3 and titles it "AI Meeting Assistant".